Marta had just taken over administration of her company's Anthropic organization. Her predecessor had kept a spreadsheet of the storage buckets tied to the account, and she doubted that it was current. She wanted the answer from the API itself, with the most recently added entries at the top.

The Claude API has a beta endpoint for this, List External Storage. A `GET` request to `/v1/organizations/external_storage` lists the organization's External Storage, and the results arrive newest first, so the latest additions lead the first page.

```bash
curl https://api.anthropic.com/v1/organizations/external_storage \
    -H 'anthropic-version: 2026-10-21' \
    -H 'anthropic-beta: efs-2026-10-01' \
    -H "Authorization: Bearer $ANTHROPIC_API_KEY"
```

Marta can rebuild her spreadsheet from the `data` array in the response without sorting it by age herself.